**Does a Claude Tag `bearer` credential add the word "Bearer" for me?**

*Since the type is called `bearer`, I assume I paste in only the raw token?*

No. In the Claude Tag API (beta, Claude Enterprise only), a `bearer` credential adds HTTP headers to Claude's request exactly as you define them, overriding any existing header of the same name. The `headers` field is a list of objects, each needing a `name` and a secret `value`. That `value` is the complete header content, so any scheme is yours to include:

```json
{
  "type": "bearer",
  "headers": [
    {"name": "Authorization", "value": "Bearer YOUR_TOKEN"}
  ]
}
```

That object is the credential's `auth` field. Check pasted tokens for stray spaces, because a `value` can't begin or end with one.